**Blocking one shell removes both**

Gareth, an IT administrator, wants Claude Code to run his team's commands in one shell only. His idea is to block the shell they don't use and leave the other available. He adds a deny rule for Bash, and afterward Claude has no PowerShell tool either.

This is how Claude Code's permissions work: denying Bash also turns off the PowerShell tool. Claude Code says so in a configuration warning:

```
Denying Bash also turns off the PowerShell tool, so Claude has neither
```

A deny rule on Bash therefore can't be used to steer Claude toward PowerShell. If Gareth intends Claude to have neither tool, the rule does that. Since he wants PowerShell to be usable, he removes the rule that denies Bash.